**Pre-Launch Checklist: Mid-Session System Context in Claude Managed Agents (Python)**

Run through these checks before shipping code that sends `system.message`, the event that adds system-level context to a live session.

**1. Confirm the primary model.** The supported set is Claude Haiku 5.5, Claude Sonnet 5.5 and later, Claude Opus 4.8 and later, Claude Fable 5, Claude Fable 5.1, Claude Fable 5.2, Claude Mythos 5, Claude Mythos 5.1 and Claude Mythos 5.2. Claude Sonnet 5 is excluded.

**2. Leave subagent models out of the check.** The event is delivered only to the primary thread, so the platform looks at the agent's primary model and nothing else.

**3. Handle the validation error.** An unsupported primary model causes a rejection with `model_does_not_support_mid_conversation_system`.

**4. Match the request shape.** Here `client` is the Python SDK client and `session` is an existing session:

```python
client.beta.sessions.events.send(
    session.id,
    events=[
        {
            "type": "system.message",
            "content": [
                {"type": "text", "text": "Keep replies under three sentences from now on."},
                {"type": "text", "text": "Quote all prices in euros."},
            ],
        },
    ],
)
```

**5. Count the text items.** `content` accepts between 1 and 1000 text items, so neither an empty list nor a list of 1001 fits.

**6. Write additions, not replacements.** The agent definition's `system` field remains the top-level prompt, fixed for the session's lifetime. The event appends a `role: "system"` turn to the system context and leaves that prompt in place.

**7. Watch for pending tool events.** If the session is idle with `stop_reason: requires_action`, the standalone request above is rejected until those events are resolved; in that state the event has to trail a tool result event in the same request (or, with async tools, a `user.message`).